An iOS developer, Noor, inherited a notification service that she suspects is barely tested, and a release is coming. Claude Code's workflow for adding tests to uncovered code takes four prompts. She starts by identifying what is untested:

```text
find functions in NotificationsService.swift that are not covered by tests
```

Next comes the test scaffolding:

```text
add tests for the notification service
```

She then asks Claude Code for meaningful cases beyond that starting set:

```text
add test cases for edge conditions in the notification service
```

The final prompt runs and verifies the tests:

```text
run the new tests and fix any failures
```

For another project, Noor would swap in that project's file and service names.